Trying to be helpful, the developer of a travel-booking assistant pre-created an empty folder, `/mnt/memory/user-preferences`, on the server where the agent's saved traveler preferences would land. Since then, jobs that use those preferences fail.

The folder is the cause. In Claude Managed Agents (beta, Claude API), each memory store has a `mount_path`, the directory where it appears in the sandbox. The field is `mountPath` in Java and PHP and `MountPath` in C# and Go. A self-hosted worker creates that directory when it claims a session and removes it when it finishes with the session. If anything already exists at the path, even an empty directory, the worker fails the work item.

The fix is to leave that path unoccupied. The developer provides only the writable parent, `/mnt/memory`, and lets the worker make every store's directory.